**My notes say the Plugins API needs the `ce-plugins-2026-09-01` beta header on every call. Do I have to send it when retrieving a Plugin version?**

You don't. On the Get Plugin Version endpoint, `GET /v1/organizations/plugins/{plugin_id}/versions/{version}`, the header `anthropic-beta: ce-plugins-2026-09-01` is accepted but optional. If you drop it, the request must carry the `anthropic-version` header instead. The call below leaves out the beta header and sends `anthropic-version`. The Plugins API is limited to Claude Enterprise organizations and is unavailable when HIPAA readiness is enabled.

```bash
curl https://api.anthropic.com/v1/organizations/plugins/$PLUGIN_ID/versions/$VERSION \
    -H 'anthropic-version: 2026-10-21' \
    -H "Authorization: Bearer $ANTHROPIC_API_KEY"
```